After a long planning session with Claude, the organizer of a community theater festival has a finished volunteer schedule and a short announcement. His volunteers all work in Slack, and he would like both items to reach them without a round of copying and reformatting.

The Slack connector in the Claude marketplace addresses this step. According to its listing, the connector lets users "share messages and create canvases directly", and the listing gives the purpose as "to simplify collaboration and boost productivity". Those benefits are the listing's own claim about the connector.

Two of the connector's listed tools match the organizer's need. The tool `slack_send_message` sends a message, which suits the announcement, and `slack_create_canvas` creates a Slack canvas, which could hold the schedule. He gets the connector by choosing Add to Claude on its marketplace page at claude.com.